A stand-up summary bot for a remote design agency talks to two outside services, GitHub and Slack. The credentials for each are stored separately, and the developer assumes she must merge them before a run can use both.

No merge is needed. In Claude Managed Agents, a vault holds credentials for the MCP (Model Context Protocol) server URLs that the session's agent declares. The Ruby SDK's beta method `client.beta.sessions.create` takes `vault_ids:` as an array, so a session can attach a single vault or several of them.

```ruby
session = client.beta.sessions.create(
  agent: {type: "agent", id: agent.id, version: agent.version},
  environment_id: environment.id,
  async_tools: {type: "enabled"},
  vault_ids: [github_vault.id, slack_vault.id]
)
```

Both variables are vaults made with `client.beta.vaults.create`. With only one vault the value is still an array, written `vault_ids: [vault.id]`. The server declarations on the agent contain no auth.